**Finding relevant chunks in a RAG pipeline for the Claude API**

A retrieval-augmented generation (RAG) pipeline begins by breaking a document into chunks, which are smaller pieces of text. The step that follows is deciding which of those chunks are most relevant to the question a user has asked. This is essentially a search problem: the application has to look through all of its text chunks and identify the ones that relate to what the user wants to know.

The most common approach is semantic search. A keyword-based search looks for exact word matches between the question and the text. Semantic search works with meaning and context instead, and it considers both sides, the user's question and each individual chunk.

The tool that makes this possible is the text embedding, a numerical representation of the meaning contained in a piece of text. An embedding converts words and sentences into a format that a computer can handle mathematically. A sentence such as "I'm very happy today!" becomes a list of numbers, and so does "That movie wasn't great."

Once the question and the chunks exist as embeddings, the pipeline compares them to determine which chunks are most similar to the question. That comparison forms the core of semantic search. Generating an embedding is quick and straightforward, and the real challenge is using the embeddings effectively to find the most relevant content.